**The layout of "AI Capabilities and Limitations" on Claude Academy**

Claude Academy, found at academy.claude.com, offers a course called "AI Capabilities and Limitations". The course has an opening section, four core topic sections and a closing section.

The opening section is titled "Getting started" and holds three lessons. "Intro to AI Capabilities and Limitations" comes first, "What We Mean by AI" comes second, and "How AI Gets Its Character" comes third.

Four core topics make up the middle of the course, and each has a section of its own. In course order they are Next Token Prediction, Knowledge, Working Memory and Steerability. All four sections are built the same way: a lesson that carries the topic's name, and then a "Try It Out" lesson on that same topic. The pairs are as follows:

- "Next Token Prediction" is followed by "Try It Out: Next Token Prediction".
- "Knowledge" is followed by "Try It Out: Knowledge".
- "Working Memory" is followed by "Try It Out: Working Memory".
- "Steerability" is followed by "Try It Out: Steerability".

The four topics therefore account for eight lessons. After the Steerability pair, the course moves on to its closing section, "Putting it all together and next steps". A learner who goes through the course in order meets the three introductory lessons first, then the eight topic lessons, and then the closing section.